A museum app shows a short description when visitors scan an exhibit. The developer's Claude API prompt says "use exactly 40 words," yet the lengths wander, and the longer replies keep visitors waiting.

Shorter output arrives faster, and the way to get it is to ask Claude directly to be concise or to reduce its verbosity. The form of the limit matters. Language models count tokens instead of words, so asking for an exact word count or a word limit is less effective than asking for a sentence or paragraph limit.

The developer can replace the word count with an instruction like this:

```text
Describe this exhibit in 2 sentences. Be concise.
```

For exhibits that deserve more detail, "in one paragraph" applies the same approach with a paragraph count.